Tab is one of the earliest features of Cursor, the AI coding platform. It predicts the next set of things a programmer is going to do across a codebase. In his customer Q&A with Anthropic, Cursor co-founder Michael Truell cited Tab as an example when he said that access to fast versions of Anthropic models had been big for making coding agents useful.